A data engineer is estimating how much trace data a monitoring backend will receive from her organization's Claude API traffic. She needs the export's content settings and its workspace coverage, and so far she has relied on a teammate's memory.

Both appear in the response of Retrieve a Telemetry Destination, the beta Claude API call `GET /v1/organizations/telemetry_destinations/{destination_id}`. A destination is an OTLP/HTTP endpoint that receives OpenTelemetry spans. Its `traces` object has four fields: `content_mode`, `enabled`, `endpoint_url`, and `max_content_bytes`. The separate `workspaces` object gives the coverage.

```json
{
  "traces": {
    "content_mode": "metadata_only",
    "enabled": true,
    "endpoint_url": "endpoint_url",
    "max_content_bytes": 0
  },
  "workspaces": {
    "type": "all"
  }
}
```

These are example values, with `"metadata_only"` as the content mode and `{"type": "all"}` as the coverage. She bases her estimate on what her own destination returns.